Priya maintains a documentation site and wants Claude Code to stay out of a folder of draft pages called `docs`. She added this deny rule, saw no error, and then watched Claude search the folder anyway:

```json
{ "permissions": { "deny": ["Grep(docs/**)"] } }
```

Her rule was accepted, but it never matches anything. Claude Code checks file permissions against two kinds of path rule only: `Edit(path)` and `Read(path)`. For `Write`, `NotebookEdit`, legacy `MultiEdit`, `Glob` and `Grep`, a rule with a path other than `*` is accepted but is never compared with a read, search or edit. A `Grep(docs/**)` deny rule therefore leaves Grep free to search `docs`.

Priya should write the path in a `Read` rule. Claude makes a best-effort attempt to apply `Read(path)` deny rules to reading tools such as Grep and Glob:

```json
{ "permissions": { "deny": ["Read(docs/**)"] } }
```